A solo developer behind a home-insurance quote assistant wants coding help with flagged agent behavior, but he is wary of a tool rewriting his agent's setup before he has seen the plan.

Findings from risk detection in self-hosted Claude Managed Agents, each describing one risky act in a session, have a handoff that suits this. Under **Fix with Claude Code**, **Open in** sends a prompt for the fix to Claude Code in the terminal or to Claude Desktop. The prompt asks Claude Code to do three things: confirm the finding, propose the smallest change, and wait for your approval.

Two kinds of fix have no prompt: those that change a memory and those that pause an agent. When a finding recommends removing a bad memory from a memory store, he makes that change himself.